**Q: I'm writing Java against the Claude API and can't remember what a builder method is called. What's a quick way to look it up locally?**

Inspect the SDK jar that your build already downloaded. To search for class names in the Anthropic Java SDK, list the contents of the core jar and filter them case-insensitively:

```
jar tf <anthropic-java-core jar> | grep -i <term>
```

Once you have a class, print its members with `javap`, completing the class name after the package prefix:

```
javap -classpath <jar> com.anthropic.models....
```

The first command tells you which types exist, and the second shows the methods on one of them, builder setters included. Both run quickly enough for routine name lookups.